Building modular AI applications, with tools and resources integrated in a standardized way, is the purpose of MCP, the Model Context Protocol. An engineer who wants to develop MCP servers and clients, define custom tools and resources, and manage the whole integration lifecycle can study this on Claude Academy in "Building with the Claude API" (retiring soon), in the part named "Model Context Protocol".